**New to MCP. Once I've subscribed, how often do notifications arrive? Is there a timer?**

They follow events and not a schedule. Model Context Protocol (MCP) notifications are event-driven: the server decides when to send one, based on changes in its own internal state. That is what makes MCP connections dynamic and responsive.

Your client's part, in version 2026-07-28, is choosing which event types to hear about, through the `notifications` filter of its `subscriptions/listen` request. The timing belongs to the server. With tools, for example, it sends `notifications/tools/list_changed` when its available tools change. A quiet stream doesn't prove that nothing changed, though. Delivery is best effort, so clients should also poll to keep their results fresh.